**Which Zoom Video SDK starters exist for Next.js, Nuxt or an Electron desktop app?**

All three have one. The Video SDK group of the official Zoom repository list, kept in the Zoom plugin within Anthropic's `knowledge-work-plugins` repository, includes `videosdk-nextjs-quickstart` for Next.js integration and `videosdk-vue-nuxt-quickstart` as a Vue/Nuxt quickstart. For Electron, the sample is `videosdk-electron-sample`. The same group also has `videosdk-workshop`, which is described as a workshop project. You'll find all four under the `zoom` organization on GitHub, for example at `github.com/zoom/videosdk-nextjs-quickstart`.